**Q: `/claude-api build-eval` offers three commit choices at the end. When would I include the transcripts, and when would I skip committing altogether?**

Choose "Commit the eval and transcripts" only if the transcripts themselves are evidence that you want in the repo. That option stores everything the recommended one does (runner, inputs, grader and `.claude/hillclimb/<flow>/`) and adds `traces/`, where the transcripts of the runs are kept.

"Don't commit" suits only a one-off eval that you don't plan to rerun. If you expect to check your Claude app again after a model change or a prompt rewrite, it is the wrong pick.

For the remaining cases, take "Commit the eval (Recommended)", which leaves `traces/` out.